Async tools need two things from an application on the Claude Messages API. First, the request's `tools` declares the wait tool, which Claude calls when it has nothing else to do or say until a result arrives, and which the application answers. Second, the application replies to the slow tool call with a `tool_result` block whose `status` is `"running"`. That block is called a running result, and it leaves the call open. The feature works on select models, Claude Haiku 5.5 among them.